# Review notes: a project chargeback job

These comments address four assumptions in a job that builds chargeback reports with Claude Platform's Usage and Cost Analytics API (beta, header `analytics-usage-cost-2026-08-24`). The job filters and groups by project tag, a key and value set on a project, and then looks up project names.

**Assumption 1: tag values can be lowercased before filtering.** Please send them unchanged. Tag values are case-sensitive, and a filter whose case differs can come back with no rows. An empty result also occurs when the value sits on a tag key that the organization never created, so "no rows" shouldn't be read as "no spend" until both are checked.

**Assumption 2: a mistyped key with an empty entry is harmless.** On a tag key that the organization hasn't created, an empty entry matches all usage. If a filtered figure looks like the whole organization's spend, verify the key first.

**Assumption 3: a project has one tag value per report.** If someone sets, changes, or removes the value during the range, the same project ID shows up with different values. Each value that has usage or cost gets a row, so storing a single row per ID would drop data.

**Assumption 4: Get Chat Project Usage names every project.** IDs beginning with `chan_` need Get Project Usage. Even there, `project_name` is `null` when the project is private, deleted, or unnamed. Plan a fallback such as showing the ID, since a name might not be available.